**Can I upload my whole PEM bundle when registering a tunnel certificate?**

My file has a few certs concatenated plus the key. I figured I'd paste it all into the request to the Claude Admin API and let it sort things out.

**Answer:** That file doesn't meet the requirements. Create Tunnel Certificate (`POST /v1/organizations/tunnels/{tunnel_id}/certificates`) takes one body parameter, the string `ca_certificate_pem`, holding a PEM-encoded X.509 CA certificate. It must contain exactly one certificate, it must include no private-key material, and its maximum length is 8192 characters. Extract only the CA certificate and send that:

```json
{"ca_certificate_pem": "<one PEM-encoded CA certificate>"}
```

This beta endpoint is deprecated in favor of `/v1/tunnels` on the Claude API and will be removed after a migration window.